Managed API gateways are what Anthropic's Code Modernization Playbook presents as the modern answer to legacy integration patterns. According to the playbook, modern integration architectures take point-to-point integrations and file-transfer exchanges and consolidate them into these gateways. Three capabilities are then provided centrally by the gateway: security, monitoring and version management. The playbook makes this point under integration modernization, one of its four code modernization use cases.